**Reading and changing an organization's Compliance Settings**

Reading or changing an organization's Compliance Settings on the Claude Platform takes a request to a single Organization API path, `/v1/organizations/compliance_settings`. Sending `GET` to it retrieves the settings, an operation called Get Compliance Settings. When the settings need to change, the caller sends `POST` to that same path instead, which is the operation called Update Compliance Settings.